# Decision guide: will policy-monitor catch this change?

The `policy-monitor` skill in the privacy-legal plugin (Anthropic's claude-for-legal repository) checks whether a privacy policy still matches what a team does. It has two modes. Sweep mode scans saved outputs, such as privacy impact assessments (PIAs), in a configured folder. Direct-query mode compares one described practice with the policy. Four questions show what it will and will not see.

**Did the change come from outside the organization?** If a regulation changed, use `reg-gap-analysis`. The policy monitor tracks internal practice drift and does not follow external legal changes.

**Was the decision made in email or Slack?** The skill reads neither channel for informal decisions. Its reading is confined to structured outputs saved to the configured folder.

**Is the team saving its PIAs to that folder?** If not, the sweep will miss them, because the skill does not enforce that outputs are saved. Direct-query mode works without saved outputs, so a proposed practice can still be checked by describing it as the argument:

```
/privacy-legal:policy-monitor "We want to start using behavioral data to personalize onboarding emails"
```

**Are you counting on the sweep to start by itself?** Running on a schedule requires a scheduled-tasks integration that is not bundled with the plugin. The skill's recommendation is to set a recurring reminder in your own scheduler, whether a calendar, a task manager or CI, and to run `/privacy-legal:policy-monitor` weekly.